**Q: The MCP client already sends my server a token. Couldn't I just reuse it against the third-party API and skip asking the user again?**

That is token passthrough, and it is forbidden. Under the 2026-07-28 Model Context Protocol (MCP) specification, an MCP server MUST NOT use the client's credentials for a third-party service, so it cannot act as a pass-through proxy.

Instead, the user MUST authorize your MCP server directly, in an interaction that happens outside the MCP protocol and does not involve the MCP client. URL mode elicitation initiates it: your server sends an `elicitation/create` request with `mode: "url"` and a URL that can start the authorization flow, and the user completes OAuth with the third-party authorization server. The resulting credentials stay on your server.